A game developer configured a personal MCP server whose name starts with the same word as his studio's managed server. He wonders whether Claude Code will mistake it for the studio's.

It will not. When Claude Code's sec-default mod protects an organization's tools at `tool.list`, the event that builds the session's tool pool, it identifies a managed server's tools by the whole name as the engine spells it, `mcp__<server>__`, never by a fold. A server whose name only begins like the organization's is not taken for it.

Plugins the organization seats work differently. A seated plugin and its own servers, under the scope `mcp__plugin_<plugin>_`, are compared fold to fold, as the registration check compares: lower case, with each run of `-` and `_` as one `_`. Policy may therefore list the id in another letter case, and another plugin whose name begins with the seated one's plus a `-` or `_` reads the same.